**Worked example: four settings changes, four earliest check times**

An administrator of an organization eligible for Enterprise Frontier Safeguards (EFS, in beta) makes four changes on Claude Platform at 09:00 on a Monday. When should each be checked?

*Workspace A is new and gets customer-owned storage, a bucket in the organization's own cloud account.* The switch usually completes within 10 minutes, though it can run longer. The first new object appears at 09:14. A further 10-minute wait applies from that moment, so checks start at 09:24.

*Workspace B already serves traffic and gets a customer-managed key (CMEK).* This is an encryption key held in the organization's own key management service; until now an Anthropic-managed key, which Anthropic uses when none is attached, encrypted the data. On a workspace with traffic the key can take up to a day, so the administrator plans for 09:00 Tuesday. Attaching a key is permanent and turns off some features.

*Workspace B, which uses Anthropic-managed storage, also changes reviewers.* The Claude Console shows **Who reviews flagged cases?**, and the administrator switches from **Anthropic** (Anthropic Human Review on) to **My organization** (off). The change needs up to 2 hours: 11:00.

*Access Transparency turns on.* This feature records access to data by Anthropic personnel, through the Compliance API, for everything it covers. Recording begins within 2 hours, so by 11:00. Delivery runs on a separate clock: an event reaches the Activity Feed within 2 business days of the access, so an access at noon Monday could appear as late as Wednesday. On Claude Platform there is no record for data in customer-owned storage, such as Workspace A's bucket.